A product manager has reworded her agent's instructions and asks whether publishing the change will leave her with two agents. In the OpenShell demo for Claude Managed Agents (`anthropics/claude-quickstarts`), it will not. The `ant apply` command reads the agent from `agents/openshell-demo.md`, whose frontmatter is the configuration and whose prose is the system prompt, and the environment from `environments/self-hosted.yaml`. It shows the plan, creates both once she approves, and records their IDs in `claude-lock.json`. Running `ant apply` again after an edit to the agent file publishes a new version of the same agent, because the lockfile remembers which resources those files became. The quickstarts repository ignores `claude-lock.json`, since every reader creates their own resources. In a project of her own, she should commit it.